Short-lived data on Claude Platform is handled with Anthropic's key. If an item's time to live (TTL) comes in under 24 hours, or if the item isn't at rest, the customer's key isn't the one that encrypts it. Cache illustrates this category. The exclusion holds for organizations that have set up customer-managed encryption keys (CMEK).